**One schema, and still over the limit**

A recipe app converts cooking blog posts into structured ingredient lists using Claude Sonnet 5.6 on Vertex AI. Every request carries the same JSON output schema, the definition of the JSON shape the reply must take. During a bulk import the developer sees HTTP 529 responses. The advice to send fewer different schemas cannot apply, because there is only one.

On Claude Opus 5.6 and Claude Sonnet 5.6, each organization has a share of time to compile JSON output schemas. Using it up is more likely, even with a single schema, in these setups:

- Amazon Bedrock
- Vertex AI
- HIPAA readiness
- A customer-managed encryption key

The remedy in all four is to send requests more slowly, so the developer lowers the pace of the import. The condition appears as a 529 on Bedrock and Vertex AI, and otherwise as a 429 with error code `schema_compilation_rate_limit_exceeded`.